A developer runs a recipe-testing assistant whose nutrition batch job takes minutes. She plans to answer that tool call at once and deliver the output later. Filling in her architecture notes, she wants to know whether Anthropic stores anything extra while the call is open.

Async tools on the Claude Messages API, which mark an open call with a `tool_result` block whose `status` is `"running"`, are eligible for zero data retention (ZDR). Restrictions apply to Covered Models. Used without a message thread, they add no storage of their own.

Her notes change if the conversation moves onto a message thread. Message threads aren't ZDR eligible, and the thread's own retention then applies to the whole conversation. That includes calls that are still running.